**Q: How do I find my IDs after `ant apply`, and how do I check that the Modal demo works?**

`ant apply` records IDs in `claude-lock.json`, keyed by the file that declares each resource. For example, `jq -r '.resources["./environments/webhook-demo.yaml"].id' claude-lock.json` returns the `env_...` ID. To test the claude-quickstarts Modal demo, create a session from its `modal` directory and watch the logs:

```sh
lock=../webhook-demo/claude-lock.json
agent=$(jq -r '.resources["./agents/webhook-demo.md"].id' "$lock")
environment=$(jq -r '.resources["./environments/webhook-demo.yaml"].id' "$lock")
ant beta:sessions create --agent "$agent" --environment-id "$environment" \
  --initial-event '{type: user.message, content: [{type: text, text: "Which tools do you have? Try each one."}]}'
modal app logs self-hosted-sandboxes
```

The Sandbox's own output, the `[runner]` lines, appears in the Modal dashboard under Apps -> self-hosted-sandboxes -> Sandboxes.